While skimming output from a documentation bot, a technical writer notices replies with bracketed blanks where numbers belong. She wonders whether an automated grader would catch them.

One did in the July 2024 Claude Cookbook guide "Retrieval augmented generation". During the recorded summary-indexing run, Claude 3 Haiku generated answers and Claude 3.5 Sonnet judged each against a reference answer. The judge failed an answer that contained these placeholders instead of actual values:

```
[RESULT_ACCURACY]
[RESULT_COST]
[RESULT_RESPONSE_TIME]
```

The reference gave 89.01% accuracy, 1.61 seconds and $0.0004 per request. The judge also noted misdescribed metrics: "average time" in place of "95th percentile response time", and "total cost" in place of "cost per request routing". To get the same kind of check, she needs reference answers that state the exact values and metric names.